**dd-checklist Step 1: Scope the Diligence**

The first step of the dd-checklist skill, in the private-equity plugin of Anthropic's anthropics/financial-services repository, tells Claude to ask the user five things. It asks for the target company's name, sector and business model, and for the deal type: platform acquisition, add-on, growth equity, recap or carve-out. It asks about deal size and complexity, which determine the depth of diligence. It asks for key concerns to prioritize, such as customer concentration, regulatory or environmental issues. Finally, it asks when the LOI (letter of intent) or close is targeted.